**Need a realistic mock of Claude's `usage` with prompt caching for unit tests**

*What shape should the fixture have, and must any numbers agree?*

This is a valid example for a Claude API response that uses both cache lifetimes:

```json
{
  "usage": {
    "input_tokens": 2048,
    "cache_read_input_tokens": 1800,
    "cache_creation_input_tokens": 248,
    "output_tokens": 503,
    "cache_creation": {
      "ephemeral_5m_input_tokens": 148,
      "ephemeral_1h_input_tokens": 100
    }
  }
}
```

One relationship has to hold: `cache_creation_input_tokens`, the number of tokens written to the cache, equals the sum of the values inside `cache_creation`. Here 148 tokens written with a 5-minute lifetime plus 100 written with a 1-hour lifetime give 248. That makes a good assertion for your tests. `cache_read_input_tokens` counts tokens retrieved from the cache, and `input_tokens` counts only those after the last cache breakpoint.